A recipe service wants every request to trigger its nutrition lookup, so the developer makes the call mandatory. The Claude API answers with a 400 error, although the same request passed when Claude chose for itself.

The service uses extended thinking, the deprecated thinking type, and the conflict lies in `tool_choice`, the field that controls whether Claude must call a tool. The values `auto` and `none` work with extended thinking and with adaptive thinking. The values that force a call, `any` and `tool`, return a 400 error under extended thinking.

Setting `tool_choice` back to `auto` and stating in the prompt when to run the lookup clears the conflict. Adaptive thinking does accept `any` and `tool`, except on models that don't support forced tool use, but the response then begins with the call and contains no thinking block.